Before anyone has typed much, the support agent that Amara administers already shows a sizable amount of context consumed. She has been switching integrations off one at a time to find the heavy one.

A single call to `getContextUsage()` in the TypeScript Agent SDK attributes tokens item by item. `mcpTools` covers individual MCP tools, with each entry holding `name`, `serverName`, `tokens` and an optional `isLoaded`. `agents` covers subagents, with `agentType`, `source` and `tokens`. `memoryFiles` lists each loaded memory file with its `path`, `type` and cost in `tokens`. Printing the three lists shows Amara where the tokens go.

```typescript
// q is the Query object that query() returned
const usage = await q.getContextUsage();
for (const t of usage.mcpTools) console.log(t.serverName, t.name, t.tokens);
for (const a of usage.agents) console.log(a.agentType, a.source, a.tokens);
for (const m of usage.memoryFiles) console.log(m.path, m.type, m.tokens);
```